**Does prompt caching make Claude return stored or lower-quality answers?**

*My colleague says turning on caching in the Claude API means we get a saved reply back, or that quality drops. Should I rerun my thinking on this before enabling it?*

Your colleague is mistaken on both counts. Prompt caching works on the input side: it lets the API resume from a prompt prefix it has already processed, which reduces processing time and cost. Output token generation is unaffected. The response you receive is identical to the one you would get with caching unused.

In the Messages API, adding `cache_control` therefore changes how input is processed and how it is reported in `usage` fields such as `cache_read_input_tokens`. It does not replay an earlier answer or alter how the new one is generated.